**Removing the bubblewrap AppArmor profile added for Claude Code**

The `/etc/apparmor.d/bwrap` profile, which you add on Ubuntu so that bubblewrap can work for Claude Code's Bash sandboxing, can be removed with one command:

```bash
sudo rm -f /etc/apparmor.d/bwrap /etc/apparmor.d/disable/bwrap-userns-restrict
```

Besides deleting your profile, the command re-enables Ubuntu's `bwrap-userns-restrict` profile if you had disabled it. Restart your computer after running it.